**When a blocked connector is still available to a Claude Enterprise member**

A member can keep using a connector that one of their custom roles sets to "Blocked." This happens in Claude Enterprise when another role they hold grants that connector, since grants from different roles add together and the most permissive one wins. An admin tracing the cause can look at the connector's row on the role's Connectors tab: a cross-role conflict warning appears there whenever other roles grant the connector at a different level, listing those roles by name with links to each.